**Q: Chat and Talk tools in Zendesk MCP Bridge: what are they called?**

The Zendesk MCP Bridge plugin for Claude lists four tools whose names refer to chats or to Talk. All four share the prefix `C_zendesk-public-api_`, which has hyphens inside `zendesk-public-api`. The full names are:

```
C_zendesk-public-api_get_chat
C_zendesk-public-api_list_chats
C_zendesk-public-api_get_talk_account_overview
C_zendesk-public-api_get_talk_current_queue_activity
```

Two are named for chats: `get_chat` for getting a chat and `list_chats` for listing them. The other two are named for Talk: `get_talk_account_overview` for an account overview and `get_talk_current_queue_activity` for current queue activity. They appear in the plugin's Claude marketplace listing alongside its ticket, help center, user and incident tools.